An IT help desk team in Paris already sends Claude single requests from `eu-west-3`. They now want agents that work through ticket backlogs, and they assume the same region will do.

Claude Managed Agents on Amazon Bedrock has its own region list, shorter than the 27 regions of the Messages API. It is available in 14 AWS regions:

- Asia Pacific: `ap-northeast-1`, `ap-northeast-2`, `ap-south-1`, `ap-southeast-1`, `ap-southeast-2`
- Canada: `ca-central-1`
- Europe: `eu-central-1`, `eu-north-1`, `eu-west-1`, `eu-west-2`
- South America: `sa-east-1`
- United States: `us-east-1`, `us-east-2`, `us-west-2`

Paris is absent. The team's European choices for the agents are Frankfurt (`eu-central-1`), Stockholm (`eu-north-1`), Ireland (`eu-west-1`) and London (`eu-west-2`). Claude Managed Agents also uses its own endpoint, client and setup, distinct from the `bedrock-mantle` endpoint the team calls today.